A C# developer at an auction house labels his bidding-records integration "lots" and assumes that the saved login will be found by that label. It will not. In Claude Managed Agents (beta), the `name` of a Model Context Protocol (MCP) server links it to its `mcp_toolset`, while credentials from a vault (a registered collection of credentials attached to the session) are matched by URL.

Suppose the agent's `mcp_servers` entry is:

```json
{ "type": "url", "name": "lots", "url": "https://lots.example.com/mcp" }
```

The vault then needs a `static_bearer` or `mcp_oauth` credential whose `mcp_server_url` refers to that same server. In C# the field is `McpServerUrl`; Java uses `mcpServerUrl`, PHP `mcpServerURL` and Go `MCPServerURL`. Without a matching credential, the connection is attempted unauthenticated. On Amazon Bedrock, AgentCore Gateways take the place of server URLs.